The LegalZoom plugin, which offers contract review through the Claude plugin marketplace, attaches two things to everything its AI produces, according to its listing. The first is confidence scores. The second is a clear disclaimer that the analysis does not constitute legal advice. The listing says this applies to all AI-generated analysis from the plugin.